The "readers also liked" panel of a book club app compares one blurb's vector against all the others. Its hand-written Python loop divides by both vector lengths for every pair, and the panel loads slowly.

That division is unnecessary with embeddings from Voyage AI by MongoDB, a third-party provider (Anthropic offers no embedding model). They are normalized to length 1, which makes cosine similarity equivalent to the dot product, and the dot product is faster to compute:

```python
import numpy as np
import voyageai

vo = voyageai.Client()
blurbs = ["A sea voyage goes wrong.", "Two sisters open a bakery."]
doc_embds = vo.embed(blurbs, model="voyage-4", input_type="document").embeddings
query_embd = vo.embed(
    ["shipwreck story"], model="voyage-4", input_type="query"
).embeddings[0]
print(blurbs[np.argmax(np.dot(doc_embds, query_embd))])
```

Euclidean distance is a third option, and its rankings are identical to those of cosine similarity.